**Briefing for operations leads: what the process-optimization skill delivers**

*Subject.* This briefing covers `process-optimization`, a skill in Anthropic's Operations plugin. The skill is a set of written instructions that Claude follows when asked about an inefficient business process.

*When it applies.* According to its description, the skill is triggered when a user describes an inefficient process they want fixed. It is also triggered by phrases such as "bottleneck", "too many steps", "streamline this workflow", "how can we improve" and "this process is slow".

*What comes back.* The skill's output instruction is one sentence: "Produce a before/after process comparison with specific improvement recommendations, estimated impact, and an implementation plan." A lead reviewing the result should therefore find the process as it is now set against the proposed version, concrete recommendations, an estimate of their effect, and a plan for carrying them out. The impact in this deliverable is an estimate.

*How impact is judged.* Measure Impact is the last of four steps in the skill's framework, following Map Current State, Identify Waste and Design Future State. It lists four metrics:

1. Time saved per cycle
2. Error rate reduction
3. Cost savings
4. Employee satisfaction improvement

The metrics cover speed, accuracy, money and the experience of employees. The time metric is expressed per cycle of the process, and employee satisfaction is listed alongside the three operational measures as one of the four.